**Configuring sandbox behavior for an agent's tools**

When an agent built with the Claude Agent SDK executes tools, the sandbox behavior for that execution can be configured in the session's options. Approval questions are handled by other fields, such as `allowedTools` / `allowed_tools` for pre-approved calls. The field for sandboxed tool execution is `sandbox`, and both the Python and TypeScript SDKs call it that.